**Reviewing shell commands while the server evaluates other Managed Agents tools**

Suppose a Claude Managed Agents agent should have its shell commands approved, its web tools disabled, and its remaining built-in tools evaluated call by call on the server. A single toolset entry in the `tools` array expresses all three. Server evaluation is the `auto` policy in `default_config`, while the approval rule (`always_ask`) and the disabled tools are per-tool overrides in `configs`:

```json
"tools": [
  {
    "type": "agent_toolset_20260401",
    "default_config": { "permission_policy": { "type": "auto" } },
    "configs": [
      { "name": "bash", "permission_policy": { "type": "always_ask" } },
      { "name": "web_fetch", "enabled": false },
      { "name": "web_search", "enabled": false }
    ]
  }
]
```